A newsroom developer named Priya wants a live panel that follows one thread of an agent session as its activity comes in. She needs the right address, and she needs to know how tool results will show up.

Stream Session Thread Events, in the Claude API beta reference, streams the events of a thread:

```
GET /anthropic/v1/sessions/{session_id}/threads/{thread_id}/stream
```

The path ends in `/stream` directly after the thread identifier. That differs from the session-level Stream Events call, which is `GET /anthropic/v1/sessions/{session_id}/events/stream`, so Priya cannot simply copy the session pattern.

Her panel also has to recognize two event types. On this stream, the result of a built-in tool call can be either a `user.tool_result` event or an `agent.tool_result` event, and clients should handle both.